# Annotated trace: two requests in a Claude text editor exchange

This trace follows a syntax fix through the Messages API with `claude-opus-5-6` and the Python SDK.

**Request 1.** The call to `client.messages.create` sets `model="claude-opus-5-6"` and `max_tokens=1024`, and offers the text editor tool with a definition of only two keys, `type` and `name`. The user reports a syntax error in `primes.py`.

**Response 1.** No fix arrives yet. `stop_reason` is `"tool_use"`, and the content is a text block followed by a `tool_use` block carrying the `view` command.

**Request 2.** The API has not opened the file. The application reads it and sends the conversation back with the same `tools` list:

```python
response = client.messages.create(
    model="claude-opus-5-6",
    max_tokens=1024,
    tools=[{"type": "text_editor_20250728", "name": "str_replace_based_edit_tool"}],
    messages=[
        {"role": "user", "content": "There's a syntax error in my primes.py file. Can you help me fix it?"},
        {"role": "assistant", "content": [
            {"type": "text", "text": "First, let me take a look at the file."},
            {"type": "tool_use", "id": "toolu_01AbCdEfGhIjKlMnOpQrStU",
             "name": "str_replace_based_edit_tool",
             "input": {"command": "view", "path": "primes.py"}},
        ]},
        {"role": "user", "content": [
            {"type": "tool_result", "tool_use_id": "toolu_01AbCdEfGhIjKlMnOpQrStU",
             "content": file_contents},
        ]},
    ],
)
```

Here `file_contents` is the text the application read from `primes.py`, and `tool_use_id` repeats the `id` of the call being answered.

**Response 2.** With the code in view, `claude-opus-5-6` finds a `for` line without its colon and issues `str_replace`, the command that swaps one string for another. An input for that fix looks like this:

```json
{
  "command": "str_replace",
  "path": "primes.py",
  "old_str": "for num in range(2, limit + 1)",
  "new_str": "for num in range(2, limit + 1):"
}
```

The application then makes the replacement and returns the result.